**Keeping contributor values safe in marketplace CI scripts**

Contributors to a Claude plugin marketplace control four values that reach the shell: `url`, `repo`, `sha` and `path`. Beyond the invariant checks, each is validated again by `assert_safe_*` helpers right before it is used there. Git commands always carry the `--` end-of-options marker, and each interpolation sits inside double quotes. These measures are part of the security model of the `validate-plugins` GitHub action in anthropics/claude-plugins-community, whose calling workflow should set `permissions: contents: read`.